# What an MCP Extension Is

The Model Context Protocol (MCP) has a core specification and, around it, a set of optional additions called extensions. An extension defines a capability that the core protocol doesn't cover. The functionality may be modular, meaning a distinct feature such as authentication. It may be specialized, such as logic for one industry. It may also be experimental, a feature under incubation that could enter the core one day.

## Identifiers

Each extension is known by a unique extension identifier with two parts:

```
{vendor-prefix}/{extension-name}
```

In `io.modelcontextprotocol/oauth-client-credentials`, the vendor prefix is `io.modelcontextprotocol` and the extension name is `oauth-client-credentials`. The rules that govern MCP `_meta` keys also govern these identifiers, and the prefix can't be left off.

The prefix `io.modelcontextprotocol` marks official extensions. Third-party authors should take a domain name that they own and reverse it, much as Java packages are named, which keeps different vendors' names from colliding. The owner of `example.com` uses `com.example/` and might publish `com.example/my-extension`.

## Stages

At any moment an extension is at exactly one of three lifecycle stages: Experimental, Beta or Stable. It may later be promoted into the core specification. The stage settles which changes are allowed, who approves them, and what implementers can expect. The approver is the Extension Maintainer at all three stages, so the practical differences lie in how freely the protocol can change and how far an implementer can rely on it. SEP-3392: Extension Lifecycle, one of the MCP project's numbered proposals, describes the process in full.